**Dialing back an eager tool caller**

*I wrote "Always call a tool first before responding." in my system prompt and now `claude-opus-5-6` looks things up for small talk. What wording calms it down?*

That sentence is the strong form for pushing tool use up, so replace it. The instruction that keeps triggering conservative on the Claude API is one like this:

```text
Use your judgment about whether to call a tool or respond directly.
```

Put it in the system prompt and leave `tool_choice` at its default, `{"type": "auto"}`, where Claude makes the call-or-answer decision each turn. Under that default, Claude calls a tool when the request maps to the tool's described capability and the answer isn't already in context, and it handles conversational turns directly.